**Q: Say drug A shows a higher response rate in its trial than drug B did in a different one. The asset-comps map would then report that A outperforms B, wouldn't it?**

It shouldn't. The asset-comps synthesis phase in the anthropics/life-sciences repository holds that only a head-to-head trial supports saying one drug outperforms another. When figures come from separate trials, Claude is instructed to say so in the competitive map and to name the differences that matter: population, prior therapy, endpoint definition and length of follow-up. The drugs must not be ranked on those figures. In your example, both response rates would appear with their trials, along with a statement of how the two trials differ.